Only the text has to be supplied when creating a beta Managed Agents text block with the Claude API SDKs for API version `2026-10-21`. Go SDK v2 marshals the single allowed value of `Type` when the field is left out, so the old `Type: anthropic.BetaManagedAgentsTextBlockTypeText` line goes away. The C# assignment `Type = BetaManagedAgentsTextBlockType.Text` is likewise deleted in SDK v13. What remains is a `BetaManagedAgentsTextBlockParam` in Go and a `BetaManagedAgentsTextBlock` in C#:

```go
anthropic.BetaManagedAgentsTextBlockParam{Text: "Hello Claude!"}
```

```csharp
new BetaManagedAgentsTextBlock { Text = "Hello Claude!" };
```